Counting lines of code is an unreliable way to judge what agentic coding contributes, so teams are finding further measures of its impact, some quantitative and some qualitative. This is Anthropic's account, and its exact phrase for lines of code is "a notoriously spotty metric". The point appears in "Measuring ROI", the chapter on return on investment in the guide "Scaling agentic coding across your organization".